**Beta header `compact-2026-09-04`**

`compact-2026-09-04` is the beta header that turns on server-side compaction in the Claude API, the beta feature that replaces older messages with a summary written by Claude. The Python SDK passes it to `client.beta.messages.create` like this:

```python
betas=["compact-2026-09-04"]
```

It is needed on the request that asks for the summary. It is also needed on every later request, because each of those carries the compaction block, which is the block holding the summary.